A research assistant starts conversations on Claude Fable 5.2 and hands some follow-up questions to a different model. While measuring lost reasoning, the developer finds entries on those handoffs and starts hunting for a bug in her history handling.

Two checks share the Claude API response under preserved thinking. One tests whether the history before a `thinking` block is unchanged, and the other tests whether the current model can read the block at all. A conversation that moves to a model that cannot read an earlier block gets `model_binding_mismatch` entries. These are expected, unbilled, not a 400 in any test to date, and not a bug in the app's harness.

They still represent lost reasoning, so her report should state them. Count them apart from `prefix_binding_mismatch` entries, which are the only metric for history edits and the number her fixes should bring to zero.